Twenty minutes per topic is the time Anthropic's workshop materials suggest for seven follow-up subjects, with the tool use docs as the starting point. The subjects are the Claude Agent SDK, Message Batches, prompt caching, the MCP connector, Agent Skills in the API, structured outputs, and search results as content blocks with citations back. The materials note that "Everything here sits on the same API." These recommendations come after the six programs in the README of "Building blocks: a code-along", in the cwc-workshops repository for Code with Claude.